Shares are the resource of the Claude Enterprise Plugins API that shows who a member has given their own plugin to. Only member-owned plugins have them. The API can read shares but offers no way to change them. A share that appears in the list is also conditional: it grants access only while the organization has that kind of sharing turned on in claude.ai.